MeetGeek.ai is an AI-powered meeting assistant, according to the MeetGeek listing in the Claude marketplace. The listing says it performs three tasks on a meeting: it records it, transcribes it and analyzes it. This works across major conferencing platforms, which the listing does not name individually. The stated result is that conversations are turned into "searchable, actionable knowledge."